A university librarian is writing a short guide for faculty about an add-on that brings journal research into Claude. One professor has asked a precise question: which tools does it actually give Claude, and what are they called?

For Wiley Scholar Gateway, the connector's page in the Claude marketplace lists two tools, that is, named functions that the connector makes available to Claude:

```
search_wiley_fulltext
getUsageLimit
```

The librarian should copy the names exactly, since they follow different styles: `search_wiley_fulltext` is lowercase with underscores, while `getUsageLimit` runs its words together with capital letters. For context, her guide can add the listing's own description of the connector: it searches current literature from Wiley journals and enables Claude to generate responses grounded in peer-reviewed sources, with verifiable citations and DOI links.